Employee data counts as personal data, and employee monitoring counts as consequential, under most regulatory regimes. An AI system used only inside a company may therefore still be in scope, and the specific rule has to be verified before reaching a conclusion. This claim and warning appear in the regulatory classification step of `aia-generation`, the AI impact assessment skill in the AI Governance plugin of Anthropic's claude-for-legal repository.